**An empty POST that archives a service account**

No request body is needed to archive a service account (a named non-human identity) through the Claude API, so the curl command sets `Content-Length: 0` and puts the account's ID in the URL. The bearer token has to be an `org:admin`-scoped OAuth access token, never an Admin API key, even though the variable below is called `ANTHROPIC_API_KEY`.

```bash
curl https://api.anthropic.com/v1/organizations/service_accounts/$SERVICE_ACCOUNT_ID/archive -X POST -H 'Content-Length: 0' -H 'anthropic-version: 2026-10-21' -H "Authorization: Bearer $ANTHROPIC_API_KEY"
```

This command calls the Archive Service Account endpoint.